**Q: I'm new to Claude Managed Agents. What kinds of tools can an agent have, and how do they differ?**

A Managed Agents agent can use three kinds, and the dividing line is who executes the call.

Prebuilt Claude Agent tools come as the `agent_toolset_20260401` toolset and cover file operations, bash, web search and the like. Anthropic runs them on the session's container in `cloud` environments. In `self_hosted` environments your worker runs the file and bash tools, while the web tools stay on Anthropic's servers.

MCP tools, declared as `mcp_toolset`, are capabilities of connected MCP servers and are run by Anthropic's orchestration layer.

Custom tools are run by you: your application handles each call and returns the result.